A translation bureau opens and closes small offices often. Its network administrator keeps a hand-typed note of which addresses are approved for the company's Claude Console organization, and the note keeps drifting out of date. He wants a script to fetch the real list and compare it with the current office addresses.

That list is the IP allowlist, and a Console Admin API key can read it through Admin API endpoints that are in beta. The key is a stored secret that belongs to the organization and manages the Claude Console organization it was created in. It has no scopes to choose, so there is no allowlist permission to select when making it.

Someone with the admin role creates the key at `platform.claude.com/keys/admin-keys` and stores the `sk-ant-admin01-` secret in a secrets manager. He notes in the script that it depends on beta endpoints.